**Our repo is already connected, so Claude Tag has the code loaded in every thread, right? Why should I name it again?**

That isn't the case. When a thread starts, Claude Tag (Claude added to your channel as @Claude) has no copy of your code. It clones the repository once you name that repository in a message. So a request such as "fix this bug" should also say where the code lives, for example "fix this bug in the billing repository." After cloning, Claude works on its own copy. It also helps to put a stopping point in the same message, such as once CI passes, so Claude knows when the fix is finished.